A tailor's shop schedules suit fittings with a Python script that grabs the first item of Claude's reply and reads the appointment details from it. Occasionally that first item is a sentence of prose with no details to read.

A Claude Messages API response holds a `content` array of typed blocks, and text blocks might come before the `tool_use` block that carries the tool call. Reading by position is therefore a pitfall. Scan the array and filter on `block.type`:

```python
tool_use = next(block for block in response.content if block.type == "tool_use")
print(tool_use.input)
```

The same scan serves the end of the exchange. Once the shop's code has saved the fitting and sent the result back, it looks through the follow-up response for a `"text"` block to get the final answer for the customer:

```python
final_text = next(block for block in followup.content if block.type == "text")
print(final_text.text)
```